# How to create a Claude project tag and apply it to a project

Project tags, a beta feature of Claude Enterprise plans, label projects with a code so that spend can be reported by that code. Setup has two stages, usually done by different people.

**Stage 1: an Owner creates the tag**

1. Click "Create tag."
2. Type a name such as `cost_code`. It must be lowercase without spaces, and it is permanent.
3. Under Allowed values, pick "Predefined values only" so that users choose from your list, or "Any value" so that they type their own.
4. For a predefined list, fill in Values with one entry per line, or add a CSV file that has a single column headed `value`.
5. Turn on "Required" if users must set a value on new projects. This step is optional, and it applies only to new projects created on the web.
6. Click "Continue."

A suitable CSV looks like this:

```
value
CC-1042
```

When the list needs to grow, open the tag on the Project tags page and use "Add values" or "Import CSV."

**Stage 2: a project editor sets the value**

1. Open a project where you have "Can edit" access.
2. Click "Add tag" under Tags.
3. Select the tag and pick or enter the value.

Finish both stages before work begins. A new tag needs about two hours to take effect, usage in that window may remain under the previous tag or under none, and spend from before that point never counts toward it. Changing the tag afterwards leaves past spend where it was.

Every user in the organization can see tag names and values, so leave sensitive information out of both.